Genspark CTO Kay Zhu sees model capability heading in three directions in 2026, according to Anthropic's Genspark customer story. The first is effectively infinite context, built through scaffolding around the model. The second is long-horizon agents that can run for hours or days on complex tasks instead of minutes. The third is orchestration models capable of driving fleets of sub-agents in parallel. At the time of the story, Genspark had internal experiments running against each one.